Nine `error_code` values identify compaction errors in the Claude Messages API. Two mention a block: `compaction_block_ambiguous` and `compaction_block_misplaced`. Two mention tools: `compaction_too_many_tool_references` and `compaction_tool_changes_mismatch`. The remaining five are `compaction_content_mismatch`, `compaction_incomplete_turn`, `compaction_nothing_to_summarize`, `compaction_signature_invalid` and `compaction_unavailable`. Every code has its own error-details object named after it, so the value below belongs to `CompactionSignatureInvalidErrorDetails`.

```json
{ "error_code": "compaction_signature_invalid" }
```